**I've pointed our Claude apps gateway at `telemetry.googleapis.com` and set up the Google auth. Is that everything for metrics?**

One step remains. Google requires a location and an instance for metrics, so set three labels under `telemetry.resource_attributes` in `gateway.yaml`: `cloud.region`, `service.instance.id`, and `gcp.project_id`. The values below are placeholders for your own:

```yaml
telemetry:
  forward_to:
    - url: https://telemetry.googleapis.com
      auth: { google: {} }
  resource_attributes:
    cloud.region: your-region
    service.instance.id: your-instance
    gcp.project_id: your-project
```

Sessions get these labels only when `listen.public_url` is also set. Authenticating exports with Google Cloud credentials requires Claude Code v2.1.284 or later on the gateway server.